One eval run of a Claude app can report one cost in the harness's ledger and a materially different one under the accounting an API customer actually pays. The cause is prompt caching: the Claude API bills from exact token counts at the cache breakpoints, while a harness may tally cache reads and writes another way. A developer inspects that pricing logic ahead of citing absolute figures, and labels each tested model and effort combination with its billing basis.